**Don't trim the message that brought the wait tool back**

An app that calls the Claude Messages API without a message thread may treat a one-time repair as disposable. The `system` message that re-added the async wait tool after a `tool_removal` is not: every later request has to keep it in `messages`. Apps on a message thread follow another rule and send the repair along with the result, in the same continue request. The block in question is `{ "type": "tool_addition", "tool": { "type": "tool_reference", "name": "wait" } }`.